**Q: New to all this. Once a Zapier connection is working, what can make it stop?**

The build-connector skill's Zapier reference in Anthropic's Small Business plugin names three ways it breaks. The first is that the owner disconnects the app account inside Zapier, which breaks every call using that connection at once. The second is that Zapier deprecates a trigger or action version, usually with notice in its changelog and nowhere the owner looks. The third is that the task limit is reached. Zapier bills per task, roughly each action call that runs, and hitting the limit can block calls silently depending on the owner's plan settings.